**Where do I submit my storage hosts so Anthropic will approve them for my Claude connector's file transfers?**

Use the developer portal, signed in with an account that can manage your Connectors Directory listing:

1. Go to claude.ai/directory/manage, open the connector, and select the **Settings** tab.
2. Click **Add hosts** (**+**) under **File hosts**.
3. Enter the full name of each host that Claude sends files to or gets files from.
4. Click **Submit for review**.

If the **File hosts** area says that requests aren't available for your organization, send your listing's name and the hosts by email to `directory@anthropic.com` instead. The connector has to be submitted for a listing before you can request host approval.